`RequestOptions.builder().responseValidation(true).build()` produces a per-request setting in the Anthropic Java SDK that checks upfront whether the response is well-typed. The resulting `com.anthropic.core.RequestOptions` object goes in as the second argument of the client method, after the request parameters, and applies to that call. In this example, `client` is an `AnthropicClient` and `params` is a `MessageCreateParams`.

```java
import com.anthropic.core.RequestOptions;
import com.anthropic.models.messages.Message;

Message message = client
    .messages()
    .create(params, RequestOptions.builder()
        .responseValidation(true)
        .build());
```